**Briefing: the Business Websites by Sitelas plugin**

Business Websites by Sitelas is a plugin listed in the Claude marketplace, at claude.com/marketplace/plugins/business-websites-by-sitelas. Its listing states the purpose in one line: "Build and run your business website from Claude." The line has two verbs. By the listing's account, the plugin covers creating a site and also operating it afterwards, with Claude as the place where both happen.

**Intended users.** The plugin is aimed at local businesses. The listing names twelve kinds and then adds "other local businesses", so the list is open-ended. In the listing's order, the twelve are plumbers, electricians, HVAC (heating, ventilation and air conditioning), roofers, handymen, painters, landscapers, movers, auto shops, spas, gyms and clinics.

**What the listing says it offers.** Four items are named:

1. Quote forms.
2. Replies to new enquiries, drafted in Claude.
3. Price and service updates, made by chat.
4. The business's own domain, meaning its own web address.

Two of these four describe work that happens in conversation with Claude. The listing says replies to new enquiries are "drafted here", and it says changes to prices and services are made "by chat". The remaining two, the quote forms and the domain, are features of the website itself.

All of the capabilities above are claims made in the marketplace listing for Business Websites by Sitelas.